Two limits on Google's side shape how Claude Desktop on third-party inference signs in to Google's remote MCP servers. Dynamic client registration is unsupported there, and the token endpoint requires a client secret even from a **Desktop app** OAuth client. Google treats the secret of a Desktop-app client as non-confidential, which is why the Enterprise Admin Console keeps it alongside the rest of the server entry, in the **Client secret** field.